**Checking SEP-2640 limits from the skill entry**

A skill entry, the record that `skills/list` or `skills/get` returns under SEP-2640 (MCP Skills Extension proposal, created 2026-04-23, Final), holds enough to test both per-skill limits when its `resources` is an array. That array is complete, so a host counts its entries against 512 and sums their `size` values against 16 MiB before retrieving a single file. A host that declines a skill on this basis SHOULD tell the user why, rather than fail silently on a later read.